An event-planning agent is deep into organizing a conference when the venue changes its capacity. The developer wants the agent to receive this as system-level guidance and tries to rewrite the system prompt of the ongoing conversation.

In Claude Managed Agents, that field cannot be edited at this stage. The agent's configured `system` field and its model configuration, including its `inference_geo` pin, are fixed for the lifetime of a session, which is one stateful interaction with the agent.

What fits is a `system.message` event. Sending one between turns appends system-level context to the session, while the configured `system` field stays as it was. The developer sends the new capacity this way after the current turn ends.

A different model or base system prompt has to be chosen at session creation, through the `agent_with_overrides` form. An `inference_geo` value can be set inside that form's `model` override.